Users, groups and organization-wide grants on a project are all reported by one endpoint in Anthropic's Compliance API, the project's `collaborators` path. The files and documents attached to that project are reported separately, by its `attachments` path. In both requests, `{project_id}` is replaced with the identifier of the project being examined:

```http
# users, groups, organization-wide grants
GET /v1/compliance/apps/projects/{project_id}/collaborators

# attached files and documents
GET /v1/compliance/apps/projects/{project_id}/attachments
```